Consider a gateway that takes requests shaped like Amazon Bedrock's InvokeModel calls and checks a single long-lived key. Store that key in an environment variable, and write only the variable's name in the settings file of your self-hosted Claude Managed Agents server. Then choose the `gateway` provider, map each model that agents use, and select the `bedrock-invoke` format:

```yaml
inference:
  provider: gateway
  credentials:
    supplier: env
    env: { var: LLM_GATEWAY_KEY }
    send_as: { header: x-api-key }
  gateway:
    format: bedrock-invoke
    url: "https://llm-gateway.example.com/v1/model/{model}/invoke"
    model_map:
      claude-opus-5-6: "us.anthropic.claude-opus-5-6"
      claude-sonnet-5: "us.anthropic.claude-sonnet-5"
```